The multilingual handling criterion applies to any Claude ticket router that receives support requests in several languages. It assesses how accurately tickets are routed in each one, so routing accuracy has to be measured across the different languages. Non-primary languages are allowed some loss, but the aim is a drop in accuracy of no more than 5–10 percent.